**The `response` field of `AskUserQuestionOutput` (TypeScript Agent SDK)**

`response` is an optional string on `AskUserQuestionOutput`, the result of the `AskUserQuestion` tool in the TypeScript Agent SDK. It is set when the user typed a freeform reply instead of answering the structured questions. Its presence changes what Claude sees: Claude receives "The user responded: …" in place of the per-question answer list.

```typescript
type AskUserQuestionOutput = {
  // other fields omitted
  answers: Record<string, string>;
  response?: string;
};
```